Accidental viewing and deliberate access are different problems, and one Claude Platform workspace role helps with only the first. Its Claude Console limits make it less likely that a member sees session content unintentionally. Through an API key or `ant auth login`, however, that member's access equals a Workspace Developer's, so the limits aren't a security control. The role is Workspace Limited Developer, written `workspace_restricted_developer` in the Admin API.